**From "extra usage" to "usage credits" in Claude Code**

Users looking for "extra usage" in the Claude Code CLI found different wording from May 19, 2026, when version 2.1.144 renamed the term to "usage credits" across its copy. Typing `/extra-usage` still worked at that release, so existing habits did not break, but the command's new name became `/usage-credits`.